A chief legal officer has ten minutes before a board call about a leaked manufacturing process and wants to know how the analysis her team ordered will be organized. The team used `/ip-legal:infringement-triage`, the infringement-triage skill in the ip-legal plugin of Anthropic's claude-for-legal repository.

In trade secret mode the skill outputs three flag groups. Secrecy covers whether the information was not generally known and drew economic value from that. Measures covers steps such as NDAs, access controls and marking. Misappropriation covers acquisition by improper means, or disclosure or use in breach of duty. Each group shows what cuts each way, and the output adds routing according to posture, where party posture is either senior or accused. She can read the three groups to see strong and weak points, but she will find no verdict, because the skill never concludes.